A brand protection manager submitted a copyright complaint through a video platform's web form this morning, and he wants colleagues to be able to reconstruct later what was sent and when to look for pushback. The takedown skill in Anthropic's claude-for-legal ip-legal plugin calls for a post-send record once a DMCA notice has been submitted. Claude is told to write it to `<matter-folder>/takedown/<slug>/submission.md`. The record lists the service provider, the designated agent used (an address or a web form URL), the date submitted, the confirmation ID if one was returned, and the URLs targeted. It also holds the counter-notice watch date, generally 10–14 business days, and an entry for the legal hold being refreshed. A counter-notice is the sworn reply under §512(g)(3) that the other party can send to get the content restored.